**I've rewritten the bug-finding prompt in our Claude Opus 4.8 review pipeline and the output looks richer. How do I know it really improved?**

Measure it. Iterate on the prompt against a subset of your evals or test cases, and use those runs to validate gains in recall or F1 score. Recall is the share of real bugs that the reviewer reports, and F1 combines recall with precision, the share of reports that are real bugs.

Testing matters here because prompt wording can move these numbers on Claude Opus 4.8. Instructions such as "be conservative" typically raise precision while measured recall can fall, since the model might omit findings below the stated bar. Rerun the subset after each revision and compare scores.